"Driver" is the term for the part of a browser or desktop agent that does the operating. In the beta browser and computer toolsets of Anthropic's Python and TypeScript SDKs, the SDK connects Claude to your environment, and the driver carries out calls in the browser or on the desktop. The developer supplies it. It can be taken from a provider that publishes one, or the developer can write it.